**Exact date Claude Instant was retired? Need it for a postmortem on an old integration.**

November 6, 2024. Anthropic retired the Claude 1 and Instant models together on that day, so the same date applies if the integration also called Claude 1. Your postmortem timeline can include one earlier event as well: Anthropic announced the deprecation of the Claude 1 models on September 4, 2024, about two months before the retirement. Keep the two entries distinct, with September 4, 2024, as the Claude 1 deprecation announcement and November 6, 2024, as the retirement of the Claude 1 and Instant models.